**Clear attestation as a way out of the hidden-comment refusal**

**Clear attestation** ends the refusal that the Security posture page in claude.ai gives when your organization cannot see an attestation's comment. The price is high: the hidden comment is deleted with no way to undo it, and an attestation that is still in effect ends. The page asks you to confirm the clear, but that confirmation normally does not mention the comment, so it will not warn you about the loss.